**I've set up plenty of cloud integrations. To connect our cloud account to our Anthropic organization, can I just paste in the account ID and be done?**

The ID is only the start. Linking an AWS account, Google Cloud project, or Azure subscription has three stages:

1. **Identify the account.** You enter its ID in the Verification Portal, where organizations request Anthropic's programs.
2. **Grant verification access.** An admin of the account runs a short setup in your cloud. Anthropic gets read access that differs by cloud, and you can remove it later.
3. **Verify.** The portal checks the result, and the account ends up showing as Linked.

Only someone who administers the account can run the setup, which is how the link proves the account is yours. Check for reasons to wait before starting, since only Anthropic can unlink an account.